**Q: I'm new to Zoom Phone and need the basic create, read, update and delete calls for common areas. Where do I start?**

Two paths cover it, according to the Phone API reference in the partner-built Zoom plugin in Anthropic's knowledge-work-plugins repository. The collection path `/phone/common_areas` lists common areas with GET (`listCommonAreas`) and adds one with POST (`addCommonArea`). To work with one existing common area, put its ID in the path `/phone/common_areas/{commonAreaId}`. GET on that path returns its details (`getACommonArea`), PATCH updates it (`updateCommonArea`) and DELETE removes it (`deleteCommonArea`). The names in parentheses are operation IDs from Zoom's OpenAPI document. All paths are relative to the base URL `https://api.zoom.us/v2`.